**Which AI platform did Quantium pick, and on what grounds?**

Claude Enterprise was Quantium's choice for its enterprise AI platform. Teams at the data analytics and AI consultancy work on everything from strategic consulting to advanced analytics and software development, so a partner had to match that range and also meet strict security and ethics requirements. Anthropic's case study on Quantium lists five ways Claude Enterprise stood out: exceptional performance on complex analytical problems, advanced reasoning for technical challenges, industry-leading data privacy protections, a strong commitment to responsible AI development, and versatility across business and technical work.